`combined_df.drop(columns=[...])` is the pandas call that cleans the tech news DataFrame before ingestion in the March 2024 Claude Cookbook tutorial on RAG with Claude and MongoDB. The Python code calls it twice. The first call removes `_id`, which later steps don't need. The second removes the dataset's original `embedding` column, since the tutorial generates new embeddings with a VoyageAI embedding model.

```python
combined_df = combined_df.drop(columns=["_id"])
combined_df = combined_df.drop(columns=["embedding"])
```